**Does everything about my Claude requests stay inside Google Cloud on the Anthropic managed offering? And is the retention policy different from the regular API's?**

Not everything stays inside Google Cloud. Some supporting services for Claude Models on Google Cloud (Anthropic managed) process data outside it, and Anthropic's trust and safety systems are one example. Anthropic is the data processor for this offering, even though you reach it through your Google Cloud project.

Retention works as it does on the Claude API, because the offering follows the same data retention policy. That includes the policy's model-specific requirements, so a retention rule attached to a particular model on the Claude API also applies when you call that model through Claude Models on Google Cloud (Anthropic managed).